**Q: I've built up strict `deny` and `ask` rules plus a few `PreToolUse` hooks in Claude Code. Will those still hold if I install a mod?**

That depends on whether Claude Code's built-in guard is loaded. A mod is a plugin whose event handlers run inside Claude Code, and one of its abilities is approving tool calls. It can approve many tool calls that your `deny` rules, your `ask` rules, or your `PreToolUse` hooks would otherwise stop, unless the built-in guard prevents it. With the guard loaded, a user's mod can't do this by default. On Claude Code v2.1.333 or later, you can check for the guard in a local terminal session: look for the `cc-plugin-sec-default` mod in the **Built-in** tab of `/plugin`, where a check mark on the **Security default** row means it's loaded.